**Q: What was the MCP tool naming standard actually trying to achieve?**

SEP-986, the Model Context Protocol (MCP) proposal created on 2025-07-16 to specify a tool name format, set four goals:

- Tool names that are predictable and interoperable across clients.
- Room for hierarchical and namespaced names, for example using `/` and `.` as in `user-profile/update` or `admin.tools.list`.
- Support for names written by people as well as names generated by machines.
- No unnecessary restrictions that could block valid use cases.

The result balances consistency against flexibility: a fixed character set and length range, but a fairly broad one. Because SEP-986 is a Final proposal preserved as a historical record, later changes appear only in the current MCP specification and its changelog.